Writing error handling for a restaurant group's cost report, a developer assumes that an unreadable cost code would affect one row: that session would arrive without labels and the rest of the page would load. The code has a per-row fallback and nothing for a failed request.

The Compliance API's local session endpoints (Claude Enterprise organizations only) behave differently. The list, retrieve, and messages endpoints all return a `tags` object holding labels that users set on Claude Code or Cowork sessions. If the API can't read the tags of even one session, the whole request returns a 503 error. On the list endpoint, that means the other sessions on the page don't arrive either.

The right response is to retry the request with backoff, waiting longer between attempts. The report should not record the 503 as an empty page or mark those sessions as untagged.